**Q: We call Claude both directly and via Google Cloud. Do I need two sets of tool definitions for computer use and browser use?**

One set is enough. On August 20, 2026, the `computer_toolset_20260801` (computer use) and `browser_toolset_20260801` (browser use) toolsets became available on Google Cloud, and requests there used the same `tools` entries as on the Claude API. The model list matched as well. Both platforms offered the toolsets for these five models:

- Claude Fable 5
- Claude Mythos 5
- Claude Opus 5
- Claude Sonnet 5
- Claude Opus 4.8

The Claude API had received the toolsets for those models a day earlier, on August 19, 2026.